Weekly check-ins with Claude Cowork pilot teams are meant for hearing about edge cases, not for micromanaging, says Anthropic's guide "Deploying Claude across your organization." Pilot teams surface edge cases fast, and hearing about them while they are fresh allows action before a broader rollout. The guide also encourages champions, the early adopters leading the pilot, to show impact live. Its illustration is a legal team watching a four-hour contract review happen in forty-five minutes on a real contract they recognize, after which they become champions too.